To try out a company-wide server rollout, platform engineer Yusuf pasted the configuration into his own `~/.claude/settings.json`. Claude Code showed a warning, and no server appeared.

```json
{
  "managedMcpServers": {
    "search": { "type": "http", "url": "https://search.example.com/mcp" }
  }
}
```

The key he used, `managedMcpServers`, supplies remote MCP servers to all users, and it takes effect only in managed settings, which are the ones an organization deploys. Placed in user, project or local settings, it is ignored with a warning. Yusuf needs to move the block into managed settings, such as `managed-settings.json`, and run Claude Code v2.1.259 or later.

Where he tests matters too. Claude Code doesn't read the key in the Claude Desktop app's Code tab on a third-party deployment, nor in the app's Cowork sessions, so the server isn't provided by this key there.